**Filing status values in the entity-compliance tracker**

The `status` field on each filing in `compliance-tracker.yaml`, the tracker of the entity-compliance skill in Anthropic's claude-for-legal corporate-legal plugin, takes one of four values. `current` means filed for the current period with nothing due within 90 days. `due_soon` means due within 90 days. `overdue` means the due date has passed with no filed date recorded. `unknown` means there is no information and manual confirmation is needed.

```yaml
            status: "[current / due_soon / overdue / unknown]"
```